**To swap the token on a `bearer` credential, do I delete it from the Claude Tag Bundle and create a new one?**

There's no need; call `update` with a new `auth` object. A `bearer` credential sends an API key or token in an HTTP header, and in Python you rotate it like this:

```python
import os
import anthropic

client = anthropic.Anthropic()
secret = os.environ["NEW_BILLING_API_KEY"]

credential = client.beta.organization.claude_tag.bundles.credentials.update(
    "apc_01SvpyRQK3nN6eH9uhRA7n1q",
    bundle_id="capp_011CZkZjLP1cWxj5EtMmdgbq",
    auth={
        "type": "bearer",
        "headers": [{"name": "Authorization", "value": f"Bearer {secret}"}],
    },
)

print(credential.id)
```

The printed `id` matches the one you passed in. Send every header the credential needs, check its hosts and settings first, and wait a few minutes before revoking the old token. The Claude Tag API is in beta for Claude Enterprise organizations only.